One Java codebase for a history museum's audio tour scripts reaches Claude Fable 5.2 (`claude-fable-5-2`) by two routes. On the first, a declined request is handed to another model by the server. The second route's provider has no such support, so there a refused request simply stops.

Refusal fallbacks are opt-in, and they come in two forms. The server-side form is the beta `fallbacks` parameter, sent with the beta header `server-side-fallback-2026-07-01` on the beta messages call. For providers without server-side support, the Claude Java SDK supplies a client-side form, the `BetaRefusalFallbackInterceptor`. The museum's developer keeps `.fallbacksDefault()` and `.addBeta(AnthropicBeta.SERVER_SIDE_FALLBACK_2026_07_01)` on the first route and uses the interceptor on the second. The Java SDK repository has example code for it at `anthropic-java-example/src/main/java/com/anthropic/example/FallbacksExample.java`.